An engineering manager has a set of failing tests for user accounts and wants an AI coding tool to write the code that satisfies them. He is unsure how to word the request so that the tests define the job.

The appendix of Anthropic's guide "Scaling agentic coding across your organization" gives a wording in Step 3 of its test-driven development example, where tests come first and the implementation follows. The command to Claude Code is:

```
claude-code --task "Implement the AuthSystem class to pass all the existing tests. Focus on security best practices for password hashing and JWT token management."
```

The first sentence names the class to build and sets the existing tests as its target. The second directs attention to password hashing and to JWTs, the tokens the system issues for access, refresh and password reset. The guide shows Claude Code's response as a file named `auth_system.py`.